**Executors limited to 5.1 and 5.2 Fable or Mythos advisors**

An advisor must be at least as capable as the executor that calls it, and the Claude API rejects invalid pairs with a 400. In the beta advisor tool, "executor" means the request's top-level `model` and "advisor" means the tool's `model`. One pair of executors allows no Opus, Sonnet or Haiku advisor, nor `claude-fable-5` or `claude-mythos-5`, leaving `claude-fable-5-1`, `claude-mythos-5-1`, `claude-fable-5-2` and `claude-mythos-5-2` as the choices. Those executors are Claude Fable 5.1 (`claude-fable-5-1`) and Claude Mythos 5.1 (`claude-mythos-5-1`).